**Q: A collaborator sent me an AnnData object with no notes. How can I tell whether the matrix holds raw counts before I hand it to scvi-tools, and what do I do if it doesn't?**

Print the largest value in `adata.X` and test whether the stored values equal their integer versions. The scvi-tools troubleshooting guide in Anthropic's bio-research plugin uses this check, because scvi-tools requires raw integer counts:

```python
import numpy as np
print(f"X max: {adata.X.max()}")
print(f"Contains integers: {np.allclose(adata.X.data, adata.X.data.astype(int))}")
```

If the data turns out to be normalized, the guide recovers it from `adata.raw`. That step applies only when the object has a `raw` attribute and it is not None:

```python
if hasattr(adata, 'raw') and adata.raw is not None:
    adata = adata.raw.to_adata()
```